Odile manages a small translation agency and has stopped reading automated digests. They all begin with a long inventory of routine activity, and the one item that needs a decision is buried at the bottom.

The report from standing mode, the scheduled CRM sweep of the crm-autopilot skill in Anthropic's small-business plugin, is ordered the other way. It leads with "Needs you", which holds items such as drafted follow-ups to review or a passed close date to decide on. After that come "Logged automatically", "Proposed field updates" and "No next step set".

The skill tells Claude never to open with a list of everything logged, because that reads as noise and trains the owner to skip the report. Odile can read the first part and act on it. Everything below is there for when she wants to check.